**Version, beta and workspace values when deleting a skill**

When deleting a skill with the Claude API, a caller can attach a version string, a list of beta values and a workspace ID as HTTP headers. None of the three is marked as required for the beta Delete Skill call (`DELETE /v1/skills/{skill_id}`). The version string goes in `anthropic-version`, the workspace ID string goes in `anthropic-workspace-id`, and the array of `AnthropicBeta` values goes in `anthropic-beta`.